**I heard the cache only looks back 20 blocks, so I cap my agent at a handful of simultaneous tool calls. Necessary?**

That cap isn't needed for caching on the Claude API. A `cache_control` breakpoint walks backward at most 20 positions to find an earlier cache entry, but positions and blocks are not always one to one. A run of consecutive `tool_use` blocks counts as a single position, and a run of consecutive `tool_result` blocks does too. A turn with many parallel tool calls therefore leaves the previous request's entry inside the lookback window.

The limit still applies to other content. A turn that adds more than 20 positions through long sequential tool loops or many text/image blocks can push the entry out, and the next request misses silently.